**Q: I assume high-resolution images are opt-in, so my click-point scaling code from Claude Opus 4.5 stays valid on Claude Opus 5.6 until I enable them. Right?**

No, there is nothing to opt into. Claude Opus 5.6 applies high-resolution image support automatically, so the higher limits are in effect as soon as you switch models:

| Limit | Claude Opus 4.6, 4.5, 4.1 | Claude Opus 5.6 |
|---|---|---|
| Long edge | 1,568 pixels | 2,576 pixels |
| Visual tokens | 1,568 | 4,784 |

Any code that rescales point or bounding-box coordinates should use the Claude Opus 5.6 values. Left on the lower limits, it can give wrong coordinates. Notice that the old number was 1,568 for both limits while the new numbers differ, so update the pixel limit and the token limit separately.